For a Claude conversation that should appear in neither your chat history nor Claude's memory, look for the ghost icon at the upper right when you start a chat outside a project. Clicking it opens an incognito chat, which users on Free, Pro, Max, Ultra, Team and Enterprise plans can all use. Claude picks up remembering again after that chat is closed. Members of Team or Enterprise organizations should know that such chats still show up in standard data exports and remain governed by their organization's retention policies.